**Claude on Amazon Bedrock and Google Cloud Vertex AI: billing**

Amazon Bedrock and Google Cloud Vertex AI each offer Claude to government agencies as a managed service. Usage on these platforms is typically pay-per-token, charged at standard Bedrock or Vertex AI pricing. The bill comes from the cloud provider. For pricing and commitment requirements, Anthropic directs agencies to contact their AWS or Google Cloud account team.